**Q: Long prompt or short? What did Anthropic's sales team find?**

The team behind Anthropic's buying agent, a chat agent for prospective Claude buyers, experimented with prompts of varying length, complexity and structure and found that "less is more" worked best. Sales development leader Carl Johnson, writing on September 30, 2026, gave his explanation: models of that time could understand complex, nuanced goals and work backwards from them. He did not name a model version. In practice, he said, the approach meant getting out of Claude's way by giving it the knowledge and context it needs, such as what seat-based pricing covers or when billing cycles run.